# What Agentic Coding Is and Where It Is Used

Claude Code is Anthropic's agentic coding tool. It understands a codebase, edits files and runs commands. The word "agentic" separates this kind of tool from basic code completion. In the article "How to scale agentic coding across your engineering organization," Anthropic describes the difference in two parts: agentic coding tools understand broader context, and they handle multi-step tasks. They can plan an approach and then work through the implementation details, and they need less hand-holding than earlier AI coding assistants did.

The article names four common applications of these tools:

1. Legacy system modernization
2. Faster onboarding
3. Incident response assistance
4. Broader technical participation

Anthropic presents the four as starting points rather than an exhaustive account of what agentic coding can be used for, so an organization should not read them as the limits of the technology.

The article treats the choice of tool as the smaller part of the adoption problem. Drawing on work with engineering teams across different industries, it reports that successful adoption depends less on the specific tool and more on how an organization approaches four matters: workflow changes, skill development, team dynamics and success measurement. All four concern the people and processes around the software. On this account, a leader who knows what Claude Code can do still has to decide how work will change, how engineers will build skill, how teams will be affected and how results will be measured.